When a user in an eligible Claude Enterprise organization marks a claude.ai chat with a cost code, a reviewer can read that value through the Compliance API. Such tags can be set on chats outside projects. Each one comes back as a key paired with its current value, so cost code CC-4410 appears as `"cost_code": "CC-4410"`. The field that carries these pairs is `tags`, found in responses from the List chats and Get chat messages endpoints.